**The Cardputer Buddy app bundle and its layout on the device**

The cwc-makers plugin, kept in Anthropic's claude-plugins-official GitHub repository, supports the Code-with-Claude Makers kit built around the M5Stack Cardputer-Adv. Two of its skills divide the work. The m5-onboard skill provisions the device, and the cardputer-buddy skill is for iterating afterward on the MicroPython app bundle, which consists of Claude Buddy, Snake and Hello. The second skill assumes that provisioning is already done.

The bundle's code lives in a local clone of the `build-with-claude` repository. Its `buddy/` directory is the MicroPython payload that m5-onboard installs onto the device's `/flash/`, and cardputer-buddy tells Claude to work inside that clone. On the device, the files are arranged as follows:

```
/flash/
├── main.py              launcher menu (replaces UIFlow's boot flow)
├── buddy_*.py           shared libs (BLE, UI, state, protocol, chars)
├── burst_frames.py      sprite frames
└── apps/
    ├── claude_buddy.py  BLE client → Claude Desktop's Hardware Buddy
    ├── hello_cardputer.py
    └── snake.py
```

At the top level, `main.py` takes the place of the boot flow of UIFlow, the firmware flashed during onboarding, and presents a launcher menu. The `buddy_*.py` files are shared libraries for BLE (Bluetooth Low Energy), UI, state, protocol and chars, while `burst_frames.py` holds sprite frames. Three apps sit in `/flash/apps/`: `claude_buddy.py`, a BLE client for Claude Desktop's Hardware Buddy, along with `hello_cardputer.py` and `snake.py`.

The menu is built from the contents of that directory. At boot, `main.py` scans `/flash/apps/` and lists every `.py` file as an entry. A file placed in `buddy/device/apps/` in the clone and pushed to the device therefore shows up on the next boot.